**Preparing a connector for role-based control in Claude Enterprise**

To control a connector per team in a Claude Enterprise organization, two things must happen first, and both fall to an Owner or Primary Owner. The connector has to be added on the Organization settings > Connectors page, and it has to be connected using admin credentials. A connector that hasn't been through these steps falls outside what a custom role's connector permissions can cover.